**Passing agents from a JSON file**

Agent JSON that is kept in a file can be handed to Claude Code by its path, in a run that uses `-p`, as of the change in version 2.1.281. Writing the JSON inline still works, and `prompt` may now be left empty. The option that takes both the file path and the inline JSON is `--agents`.